# Troubleshooting: external storage and Google project data controls (Anthropic Python SDK, beta)

These entries cover two beta resources under `client.beta.organization` in the Anthropic Python SDK.

**"My script creates external storage, but I can't find where activation happens."**
Creation and activation are two calls. `external_storage.create(**params)` sends POST /v1/organizations/external_storage, and `external_storage.activate(external_storage_id)` sends POST /v1/organizations/external_storage/{external_storage_id}/activate. Each returns `BetaExternalStorage`.

```python
storage = client.beta.organization.external_storage
created = storage.create(**params)
activated = storage.activate(external_storage_id)
```

**"I need to inspect or edit an existing external storage entry."**
Read it with `retrieve(external_storage_id)`, a GET on /v1/organizations/external_storage/{external_storage_id}. Edit it with `update(external_storage_id, **params)`, which POSTs to that ID path. Both return `BetaExternalStorage`. To see the organization's entries together, call `list(**params)`, which sends GET /v1/organizations/external_storage and returns `SyncPageCursor[BetaExternalStorage]`.

**"My type annotation doesn't match the result of a delete."**
`external_storage.delete(external_storage_id)` sends DELETE /v1/organizations/external_storage/{external_storage_id} and returns `BetaDeletedExternalStorage`, a different type from the `BetaExternalStorage` of create, retrieve, update and activate.

**"Which identifier do the Google data controls methods expect?"**
They are keyed by `project_number`. The resource sits at `providers.google.projects.data_controls` and has two methods on /v1/organizations/providers/google/projects/{project_number}/data_controls: `retrieve(project_number)` reads the controls with GET, and `update(project_number, **params)` changes them with POST. The result in both cases is `BetaGoogleManagedProjectDataControls`.

```python
controls = client.beta.organization.providers.google.projects.data_controls
current = controls.retrieve(project_number)
changed = controls.update(project_number, **params)
```